**Q: I teach and need to credit the AI Fluency foundations course properly. Who holds the copyright, what's the license, and who backed it?**

"AI Fluency: Framework and foundations" on Claude Academy is copyright 2025 Rick Dakan, Joseph Feller, and Anthropic. It is released under the CC BY-NC-SA 4.0 license. The course is based on The AI Fluency Framework by Dakan and Feller. As for backing, it was supported in part by the Higher Education Authority, Ireland, through the National Forum for the Enhancement of Teaching and Learning.